A new systems administrator at a logistics firm reads about a Microsoft 365 update for Claude's desktop app and sees that it applies only to one kind of setup. He needs to work out whether his company is covered.

The setup is called Claude Desktop on third-party (3P). It is the version of Claude Desktop that sends model inference through a provider the organization configures, and it is for organizations that route Claude Desktop through their own inference provider.

His test is therefore a single question: did the firm configure its own provider for Claude Desktop's model inference? If it did, the firm uses Claude Desktop on 3P, and the Dec 10, 2026 Claude changelog entry applies. That entry added SharePoint lists and HTML pages, OneNote, sharing links, and coworker contact details in people search to the built-in Microsoft 365 connector, as the admin's settings allow.